**Which errors should my handler expect when attaching a workspace to a service account? Anything specific to that endpoint?**

One specific error code is listed for Add Workspace To Service Account, the Claude API's beta method at `POST /v1/organizations/service_accounts/{service_account_id}/workspaces`: `sandbox_egress_restricted`, which arrives with HTTP status 403. Read it from `error.details.error_code` in the response body, and match on that value when you need to recognize this particular failure.

The method can also return the general HTTP errors that any Claude API method may produce, so keep a fallback branch. Two more rejections are worth handling: an archived workspace returns 400, and an archived service account is refused.